A report writer for a real estate analytics site occasionally throws a lookup error. Its parser pairs each tool call with a result by ID, and some responses contain a call to the stronger model with nothing answering it.

This is a legitimate state for the advisor tool, a beta feature of the Claude Messages API (header `advisor-tool-2026-03-01`) that lets an executor model consult an advisor model. A successful call normally yields a `server_tool_use` block followed by an `advisor_tool_result`. A response can also finish with `stop_reason: "pause_turn"` before the advisor has run. It then includes the advisor's `server_tool_use` block and no `advisor_tool_result` for it.

The parser should check `stop_reason` first and treat the unmatched block as a pending call, not a malformed response. Sending the assistant message back unchanged, with the same tool and header, resumes the turn.